# How to set up the runtime of a Zoom Meeting SDK Linux bot

These steps follow the `meeting-sdk/linux` skill of the Zoom plugin, a partner-built plugin in Anthropic's knowledge-work-plugins repository. They cover memory, the event loop and threading for a headless C++ meeting bot.

**Step 1: put raw data on the heap.** Before calling `InitSDK(init_params)`, set all three raw data memory modes to heap. The skill advises doing this every time, because large frames can otherwise overflow the stack.

```cpp
init_params.rawdataOpts.videoRawDataMemoryMode = ZoomSDKRawDataMemoryModeHeap;
init_params.rawdataOpts.shareRawDataMemoryMode = ZoomSDKRawDataMemoryModeHeap;
init_params.rawdataOpts.audioRawDataMemoryMode = ZoomSDKRawDataMemoryModeHeap;
```

**Step 2: run a GLib main loop.** The SDK delivers its callbacks through the GLib event loop. Include the header, create the loop, register any periodic work, and run it. The last call blocks until the loop quits.

```cpp
#include <glib.h>

GMainLoop* loop = g_main_loop_new(NULL, FALSE);
g_timeout_add_seconds(10, check_meeting_status, NULL);
g_main_loop_run(loop);
```

Here `g_timeout_add_seconds` registers `check_meeting_status` as a periodic task with a 10-second timeout. A bot that skips this step never receives a callback, and its attempt to join the meeting hangs indefinitely.

**Step 3: write callbacks for SDK threads.** Callbacks execute on threads owned by the SDK, so the skill gives four rules:

- Keep heavy operations out of callbacks.
- Never call `CleanUPSDK()` from inside a callback.
- Hand data to the rest of the program through thread-safe queues.
- Guard shared state with mutexes.